Three spellings of one supplier's name have turned up in a procurement analyst's reports, and she needs to know which record her company treats as authoritative. She would also like her AI agent to show what is in the purchasing dataset and tell her something about its columns. Her company runs Informatica's IDMC.

The Informatica Data Exploration MCP server, listed as a plugin in the Claude marketplace, gives AI agents direct access to three things across IDMC: dataset contents, column-level insights, and MDM golden-record queries. MDM stands for master data management, and a golden record is the mastered version of an entity such as a supplier. Her supplier question is a golden-record query, while her other two questions concern dataset contents and columns. The access comes from Informatica's CLAIRE data-exploration agent, which the server wraps and makes available to agents over MCP, the Model Context Protocol.